`static` is the modifier to put on a nested class that you pass to `outputConfig()` in the Claude Java SDK. That method derives the JSON schema for structured outputs, the feature that makes Claude's reply follow a schema, from the class it receives. Such a class should be declared in one of two ways: at the top level, or nested and marked `static`.

```java
static class Rsvp {
    public String guest;
    public boolean attending;
}

// on MessageCreateParams.builder():
// .outputConfig(Rsvp.class)
```